**Using a public but undocumented type from the Anthropic C# SDK**

*I was poking around in IntelliSense and found a handy public class in the `Anthropic` package that isn't documented anywhere and looks like internal plumbing. It compiles fine, so am I safe until the next major release?*

No. Being marked public doesn't give a type that protection. The Anthropic C# SDK generally follows SemVer (Semantic Versioning) conventions, but it makes an exception for library internals that are technically public yet not intended or documented for external use. Those can change in backward-incompatible ways in a minor version, so code built on them can break during a minor upgrade. Prefer documented types and methods, such as `AnthropicClient`, `MessageCreateParams` and `client.Messages.Create`. If you keep the dependency on the internal class, recheck it on every minor upgrade.